**Q: I'm an admin. Our Claude apps gateway lives on a public IPv4 range that our company owns, not a private one. Can I let people use `/login` against it from Claude Code?**

You can, with the `gatewayInternalNetworks` managed setting. Claude Code 2.1.268 (September 10, 2026) introduced it so that administrators can allow `/login` to a Claude apps gateway that sits on their organization's own public IPv4 block. It is a managed setting, so it is meant for administrators to set. Its scope is your organization's own block of public IPv4 addresses. Because the setting arrived in 2.1.268, have developers confirm their version with `claude --version`.